A history teacher, Mr. Okafor, spent ten minutes talking through a lesson plan aloud with Claude on his classroom computer. He got the answer he wanted and turned to greet a colleague at the door, expecting the spoken session to have ended by itself. It was still active.

He was using voice mode, the beta feature on all plans that lets a person speak to Claude and hear its responses. On the web and Claude Desktop, voice mode does not end after a single answer. Claude remains in voice mode until the user clicks the "Stop" button in the lower right corner of the chat window.

When Mr. Okafor is finished speaking, he clicks "Stop". He can keep going in the same conversation by typing, since the context carries over between voice and text.